**Could a new session tell me what workflow the old one used?**

*Claude Managed Agents beta, Python. I'd like to keep the original session clean and ask somewhere else.*

Ask in the session that ran it, because the agent prints the dynamic workflow from its own context. It costs one paid turn there, so get approval from whoever owns the session. Wait until the work is done (no run open, and the session idle with stop reason `end_turn`), then send this `user.message`:

```python
client.beta.sessions.events.send(
    session.id,
    events=[{"type": "user.message", "content": [{"type": "text", "text":
        "Print the workflow that you started the run with, word for word, in one code block. Do not start another run."}]}],
)
```

The reply is the agent's copy and not a record, so compare its phase names with that run's `workflow_run.created` event.